`diagnostics: null` from cache diagnostics is not proof of a prompt cache hit. On a Claude Messages API turn with a real `previous_message_id`, that value says the request matches its predecessor, and `usage.cache_read_input_tokens` may nevertheless be low or zero. Two causes account for the mismatch. The cache entry may have expired before the new request arrived, or the prompt may be shorter than the minimum cacheable length, so there was no entry to read.